**Q: Estimating costs for a research agent that fetches web pages and then runs calculations on them. Do I budget for the sandbox on top of tokens?**

That depends on the tools in the request. On the Claude API, code execution carries no charge beyond standard token costs when the request includes web search or web fetch at `web_search_20260209`, `web_fetch_20260209` or later. The waiver covers two kinds of code: the code behind dynamic filtering (where Claude filters results before they reach the context window) and any code Claude runs directly, such as your calculations. It applies per request. If your agent sends a request that uses the code execution tool with neither of those web tools included, standard code execution pricing applies to it.